**What even is Railway, and why does it show up on claude.com?**

Railway is a cloud provider for developers, and it has a listing in the Claude Marketplace on claude.com, in the part of the marketplace devoted to agents and products. The listing carries the label "Agentic Cloud Infrastructure | Powered by Claude". Its one-line pitch is that developers ship apps, databases and agents to production in minutes on what Railway calls the all-in-one intelligent cloud. The "in minutes" wording is the listing's own claim about how quickly a project goes live.